**AWS attached IAM role** is the credential type that you save on claude.ai for an `identity: aws_credentials` entry, the secrets file entry that lets Claude Code's self-hosted Agent Proxy sign requests as its AWS identity. Restart the proxy after adding or changing the entry, then add a new custom connector to a Claude Tag bundle. Choose the type under **Credential type**, in the **Self-hosted agent proxy** group. Enter the entry's hosts in **Allowed websites** and click **Connect**. You need permission to manage your whole organization, and one self-hosted environment needs an Agent Proxy key that isn't revoked or expired.